The `awss3/claude` exporter, an S3 exporter entry configured with `s3_prefix: desktop` and `marshaler: otlp_json`, puts logs from Claude Desktop on third-party (3P) into an S3 bucket as OTLP (OpenTelemetry protocol) JSON files. After it is added, the OpenTelemetry Collector must be restarted. Once someone runs a task or a Code session, files appear under this path:

```
desktop/year=<YYYY>/month=<MM>/day=<DD>/hour=<HH>/minute=<mm>/
```